A developer at a video editing startup wants two things from her AI integration: a panel that users can interact with, and a way to handle jobs that take a long time to finish. She wonders whether either one requires a change to the underlying protocol.

Under MCP 2026-07-28, the Model Context Protocol (MCP) spec release that went live on July 28, 2026, neither does. Two extensions, MCP Apps and Tasks, ship under a versioned extensions framework. The framework gives developers a formal path to add capabilities like interactive UIs and long-running work without changing the core protocol.

Anthropic calls this part of the release standardized extensions, one of three headline changes along with the stateless core and auth hardening. In Claude, MCP Apps let servers render interactive UI directly in the conversation.